When a support agent needs a professional reply to send to a customer, Anthropic's Customer Support plugin can draft one. Three things shape the draft: the situation at hand, how urgent it is and which communication channel it is meant for. The plugin's command table says the feature drafts "a customer-facing response for any situation", and the slash command that invokes it is `/draft-response`.